An application running Claude Sonnet 5.6 on the Messages API with default settings cannot read the model's reasoning, and the progress updates that the model writes between tool calls are hidden as well. Inspecting the response shows blocks that hold only a signature, with nothing to render. This is the expected default shape, and those text-free items are the model's `thinking` blocks.